**Q: Since the manifest goes in `.claude-plugin/`, I assume my commands and agents folders go in there too. Is that how Anthropic's example plugin does it?**

No. In the standard plugin example from the `plugin-structure` skill (part of the `plugin-dev` plugin in `anthropics/claude-plugins-official`), the manifest is at `.claude-plugin/plugin.json`, and it is the only file shown in that folder. The five other directories, `commands/`, `agents/`, `skills/`, `hooks/` and `scripts/`, sit at the plugin root, beside `.claude-plugin/` rather than inside it. The top level of the sample Claude Code plugin, `code-quality`, looks like this with the component contents left out:

```
code-quality/
├── .claude-plugin/
│   └── plugin.json
├── commands/
├── agents/
├── skills/
├── hooks/
└── scripts/
```